**I'm new to Claude for Financial Advisors. I assumed the prospect-intake "What to Expect" document was a long report with a portfolio review and recommendations. Is that right?**

No, it is much shorter than that. The "What to Expect" template in the prospect-intake skill of Anthropic's Claude for Financial Advisors plugin has only three numbered sections under its title and header line:

```markdown
## 1. What We Received
## 2. What Happens Next
## 3. Who You'll Hear From, and When
```

The first covers the files and accounts that were reviewed, the second says the full proposal is being prepared, and the third gives a point of contact and a timeline. None of the three headings is a portfolio review or a recommendation.